Halfway through a course on AI agents, a logistics planner named Femi hits a question that he would prefer to put to a person. A day later he also remembers a detail he left out, and he wants to see whether anyone has answered. The mentor-requests component of the AI School by MakeBox plugin for Claude handles this exchange. It prepares, opens, follows up and closes a learner's requests to the AI School by MakeBox teacher, who is a human. It is meant for use when the learner wants to ask that teacher a question, check replies or add details to a request. Femi's case touches each stage: the request is prepared and opened, followed up with his extra detail and a check for replies, and then closed.